**`default_installation_preference` is required and cannot be cleared**

`default_installation_preference` is the sole field that the marketplace update of the Claude Enterprise Plugins API accepts, and every update must include it. It holds the organization-wide installation setting for plugins in an organization-owned marketplace that lack their own. In the Python SDK:

```python
client = anthropic.Anthropic()

marketplace = client.organization.plugin_marketplaces.update(
    "marketplace_01Lp8uM5qS1yG6tV3aW4kQ7r",
    default_installation_preference="available",
)
```

Later updates can pick a different value, but `null` is not one of the choices. Once given a default, the marketplace keeps one, which matches how claude.ai behaves.